`initial_events` is an optional array on Claude Managed Agents session creation. The events it contains are sent at creation time and processed in order, which collapses creating the session and sending the first event into one call. This Python example, using the SDK's beta namespace, starts a session and delivers a first `user.message` event with it:

```python
session = client.beta.sessions.create(
    agent=AGENT_ID,
    environment_id=ENVIRONMENT_ID,
    initial_events=[
        {"type": "user.message", "content": [{"type": "text", "text": "Review the auth module."}]},
    ],
)
```